**Sending a file's changes to Claude as context**

To have one changed file's hunks accompany the next prompt in Claude Code, a person arms the file from the pane of changes. The arming is good for a single prompt only. It is not available while looking at an earlier turn, whose files lack the control. The control in question is the ask button on a file in the `/diff` pane, part of the built-in `diff` mod.